**A search that missed half the repositories**

An airline-catering company keeps services in Java, PHP, C# and Go, and an engineer searches all the code for one spelling of an agent network flag. The search finds some uses and misses others, because the SDKs name Claude Managed Agents environment fields differently. Managed Agents is in beta (header `managed-agents-2026-04-01`), and an environment is an agent's sandbox configuration.

C# and Go capitalize the fields: `Name`, `Packages`, `Networking`, `AllowedHosts` and `AllowPackageManagers`. Java and PHP write `allowedHosts` and `allowPackageManagers`. The flag that Python calls `allow_mcp_servers`, which permits outbound access to MCP server endpoints configured on the agent, has four spellings:

| SDK | Name |
| --- | --- |
| Java | `allowMcpServers` |
| PHP | `allowMCPServers` |
| C# | `AllowMcpServers` |
| Go | `AllowMCPServers` |

The engineer's search has to cover all four forms.